**Am I right that `sdk.lib` is the library I have to link against for the Zoom Meeting SDK on Windows?**

That's right. The Windows Meeting SDK skill in the partner-built Zoom plugin, from Anthropic's knowledge-work-plugins repository, uses two linker settings in the Visual Studio Project Properties. Under Linker → General → Additional Library Directories, add the folder that holds the library:

```
$(SolutionDir)SDK\$(PlatformTarget)\lib
```

Then, under Linker → Input → Additional Dependencies, name the library itself:

```
sdk.lib
```

In the skill's project layout, the `x64` and `x86` subfolders of `SDK` each have their own `lib` folder containing `sdk.lib`.